**Confirming that a project document was deleted (Claude Compliance API)**

After a project document is deleted through the Claude Compliance API, the response confirms the deletion and says which document was removed. Confirmation comes from `type`, which holds the constant string `"claude_project_document_deleted"`. The deleted document's ID comes in the string field `claude_project_document_id`. Both fields belong to the response object for deleting a project document, which is named `DocumentDeleteResponse`.